When a cost report on Claude Platform shows activity under one workspace and you want to know whether a certain request contributed, compare IDs. Rows from the Usage and Cost Analytics API have a `workspace_id` field, which holds the default workspace's own ID for default workspace usage. The request's side of the comparison, naming the workspace whose usage, cost and rate limits it counted toward, is the `anthropic-workspace-id` response header.